Is this customer linked to my app? A back end in the Claude Platform OAuth beta answers that with a plain HTTP request, since the Anthropic SDK leaves out one parameter the check depends on. The request needs four things: the customer's user profile ID (`uprof_…`), the app's client ID passed as `oauth_app_id`, the header `anthropic-beta: user-profiles-search-2026-08-30`, and authentication as the app's operator service account. The endpoint that receives them has this shape:

```
GET /v1/user_profiles/{id}?oauth_app_id=clid_01ABcDeFgHiJkLmNoPqRsTuV
```